Repeated questions about an identical script are expected when the tab has no web origin. The example approval callable for the beta browser toolset in Anthropic's TypeScript SDK stores approvals only for `http:` and `https:` pages, and asks on every gated call otherwise, including when the URL is absent:

```typescript
const page = ctx.tabURL;
const scheme = page === undefined ? undefined : URL.parse(page)?.protocol;
if (scheme !== "http:" && scheme !== "https:") {
  return askUser(question);
}
```

`askUser()` is a function you provide. The test relies on `URL.parse(page)?.protocol`, whose value includes the trailing colon.